Olu handles operations for a moving company that uses AI agents on its phone lines. On a Monday morning he has three chores: see how much money is left in the account, connect the phone system to the company's other software, and look up how a feature works.

All three fall within the ThunderPhone connector, which gives Claude access to the company's workspace on ThunderPhone, a voice AI platform for phone agents. Claude can check the account balance and pricing, manage webhooks and integrations, and search the ThunderPhone docs. A webhook is a web address that receives automatic notifications from a service. The related tools include `get_billing_summary`, `create_webhook_endpoint`, `create_integration` and `create_mcp_server`. Olu can start by asking Claude for the balance, then move on to the webhook and the documentation question.